Ingrid works half her week in product design and half in front-end engineering, and her company's Claude Enterprise administrator, Tom, has put her in both groups. Each group has a different per-member spending limit. Tom assumes the larger number applies, since with permissions the broader grant always wins.

That assumption does not carry over to spend. In Claude Enterprise, when a member belongs to two groups that both carry a cap, one organization-wide setting decides which applies: Multi-group spend limit, found under Spending defaults. The organization chooses whether the higher or the lower group cap wins.

Tom should open Spending defaults and set it deliberately. Because the setting is organization-wide, his choice covers Ingrid and every other member who sits in two capped groups. The permissions union rule leaves no choice to make, but here the decision belongs to the organization.